`month-end-prep` is a skill in Anthropic's small-business plugin, published in the GitHub repository anthropics/knowledge-work-plugins. It reconciles a business's accounting ledger at month end and exports a close packet. Its file `reference/v2_sources.md` maps additional systems that the skill can reconcile, among them Shopify, NetSuite, Xero, MYOB, Zoho Books, Ramp, Expensify, Gusto and QuickBooks Payroll. Adding these systems does not alter the procedure. The skill sums it up as "Same close sequence, same packet. More sources reconciled."